The per-case error field, or the errors sidecar, is wherever an eval runner records failures. `/claude-api hillclimb`, the workflow for tuning a Claude-powered app on a fixed eval, uses it to explain baseline zeros. Each zero-scoring case is classified as a harness error or a grader verdict, and every such case is covered, not a sample. Cases that turn out to be harness errors are excluded from the scored denominator before round 1.